Check which release produced your backup before you bring a restored self-hosted Claude Managed Agents server online. If it was 0.20.0 or newer, the backup may hold work that resumes with the first server start: scheduled deployments on the backup's schedules, and dynamic workflow runs that were still open. Such a restore includes the step that stops schedules and workflows. With a backup from before 0.20.0, you leave that step out.